A user sends one more message in an already long conversation and gets no written answer, although thinking was generated. On the Claude API this can happen when tools, messages and tool results have nearly filled the model's 1M or 200k tokens of space, and the remainder runs out partway through Claude's reasoning. The cause is truncation by the context window limit during the thinking block.